Seven meetings in a week is the threshold at which Claude is told to ask a question about how to prepare the weekly brief. The choice offered is between full research prioritized for specific accounts and abbreviated prep for every meeting. Strategic accounts default to full research. This rule for weeks of 7 or more meetings appears in the briefing guide of weekly-prep-brief, a skill in the Common Room plugin in Anthropic's knowledge-work-plugins repository.